`overloaded_error` is an error type that can show up in the middle of a Claude Messages API stream during periods of high usage. It travels in an `error` event, which the API might occasionally send among the other server-sent events:

```sse
event: error
data: {"type": "error", "error": {"type": "overloaded_error", "message": "Overloaded"}}
```

In a non-streaming request, the same condition would normally correspond to an HTTP 529. `overloaded_error` is one example of the errors that this event can carry.